**Q: Small startup, tiny marketing budget. Can Claude login bring us people who've never visited our site, or does it only help existing visitors?**

It can bring new ones. With signing in with Claude (beta), people sign up for your service from inside Claude at the moment they add your connector, provided the connector has a Verified listing. The sign-up starts from a **Continue with Claude** dialog box, which stays off for your listing until you ask Anthropic to turn it on. Reach has limits: some people never see that dialog box, such as members of Claude Enterprise organizations and people on the Claude mobile apps.